**Users of my Ruby chat UI sometimes see the same paragraph twice when a fallback model kicks in. I stream with `stream.text` and have auto-resume on. How do I fix it?**

With auto-resume on (`BetaAutoResumeMiddleware`, beta, in the Anthropic Ruby SDK), a fallback model starts the text again instead of continuing it. Text that appeared before a `fallback` block can therefore be repeated after it.

When the `fallback` block arrives, clear the reply's displayed text back to the last tool result. Change only the display: send the history back unchanged.

You also need to consume the stream differently. `stream.text` yields just the text deltas and does not include the `fallback` block. Iterate over the stream's events with `stream.each` so that you can see the block arrive.